**Field guide: HubSpot contact properties in lead-triage, grouped by purpose**

The lead-triage skill, part of Anthropic's small-business plugin, pulls a fixed set of HubSpot contact properties. Grouping them by job shows how a lead is selected, scored and placed in order.

**Selecting leads.** `lifecyclestage` decides who is in scope: Lead and MQL (marketing qualified lead) stay. `hs_lead_status` removes anyone marked Unqualified, and it does double duty as a tie-break.

**Measuring engagement.** Four properties describe how the lead and the business have interacted.

| Property | What it indicates |
|---|---|
| `hs_sales_email_last_replied` | Reply signal |
| `hs_email_open` | Open count, used only if within 30 days |
| `hs_analytics_last_visit_timestamp` | Site visit |
| `num_contacted_notes` | Outreach volume |

**Reading dates.** `createdate` gives the lead's age, which feeds the urgency score. `notes_last_updated` drives the recency penalty, a deduction for leads with very recent activity. HubSpot labels this property "Last Activity Date", and the skill's HubSpot reference notes that no `hs_last_activity_date` property exists on the contact object.

**Breaking ties.** When scores do not settle the order, `jobtitle` and `hs_buying_role` indicate the contact's authority. `num_associated_deals` shows whether pipeline is attached, and a lead with pipeline outranks one without. `hs_is_unworked` flags untouched leads: a value of `true` means nobody has touched the lead yet.